**So I had Claude Code open in one tab, ran `claude plugin install` in another, and it said it worked. The open session acts like nothing happened, though. What did I miss?**

One more step: loading the plugin. After you install a plugin from your shell with `claude plugin install`, there are two ways to get it into Claude Code. You can start a new session, or you can keep the session that's already open and run this inside it:

```text
/reload-plugins
```

Since you have a session open in the other tab, `/reload-plugins` saves you from restarting.